**Where the development effort goes when screening Claude's inputs**

Suppose a team in a Claude Enterprise organization wants its own code to decide whether a prompt reaches Claude. The code must read incoming checks in the shape Anthropic sends them and send back answers in the shape Anthropic expects. Those two shapes are the request schema and the verdict schema of Inference hooks, and the HTTPS service that implements them is called the AI security server. Building it is what developing an Inference hooks integration means. Reverse-tunnel hosts such as ngrok are blocked by Anthropic's network policy, so the server belongs on a domain the team controls.